At a community library, a Ruby service lets Claude waive late fees, and a librarian must be able to refuse a waiver before it is applied. The developer also wants a hard ceiling on the number of turns.

The Claude API's Ruby tool runner (beta) runs the tool loop and yields each assistant message before the tools execute. To refuse, take over inside `each_message` by sending the assistant message and a `tool_result` for every call:

```ruby
# inside each_message
runner.feed_messages(
  { role: "assistant", content: message.content },
  { role: "user", content: tool_results }
)
```

This prevents the fee-waiving function from running. The ceiling needs extra care: `max_iterations`, the runner's bound on the loop, does not count turns fed this way. Keep your own counter, add one for each take-over, and end the loop when it reaches your limit.